**Building a little admin CLI for Claude Managed Agents sessions. Which calls need an ID, and what does that ID look like?**

In the TypeScript SDK, session management sits under `client.beta.sessions`. Three methods act on one session and take its ID, a string with the `sesn_` prefix: `retrieve`, `delete` and `archive`. The fourth, `list()`, can be called with no arguments.

```typescript
const id = "sesn_011CZxAbc123Def456";

const sessions = await client.beta.sessions.list();
const session = await client.beta.sessions.retrieve(id);

await client.beta.sessions.archive(id);
// or
await client.beta.sessions.delete(id);
```

For your CLI, that maps to one command with no argument and three commands that expect a session ID. Archiving and deleting are separate methods.